While writing a runbook for an aquarium's visitor-guide agents, a developer lists a single edit for disabling automated review on the server. The deployment is self-hosted Claude Managed Agents on Docker Compose, and its `.env` file has collected several lines from past experiments.

Her runbook needs more steps. Setting `serve: false` under `risk_detection` in the settings file is how risk detection, the review feature, is turned off on the server. On Docker Compose, though, a `CMA_RISK_DETECTION__SERVE` line in `.env` overrides that file. If the line is present, she deletes it and then follows the Docker Compose restart step. The runbook should also open with a reminder: resume any paused agents that should run again before making these changes, because the console can't resume them once the feature is off on the server.